After months of using Claude Code in the terminal, Aisha built a refactoring tool with the TypeScript Agent SDK and assumed it would start from the same instructions. It does not: when the `systemPrompt` option is undefined, the SDK uses a minimal prompt.

To get Claude Code's own system prompt, she passes the preset object. In that form, `append` extends the prompt with additional instructions, which suits her team's house rules:

```typescript
options: {
  systemPrompt: {
    type: "preset",
    preset: "claude_code",
    append: "Prefer small functions and explain each rename.",
  },
}
```

A colleague who builds a travel-itinerary agent has no use for the Claude Code prompt. He passes a plain string, which sets a custom prompt:

```typescript
options: { systemPrompt: "You plan rail trips across Europe." }
```